**I'm mapping our Claude API calls to their data handling status. Which routes fall under the Managed Agents terms?**

Three endpoints are listed as applicable:

```
/v1/agents
/v1/sessions
/v1/environments
```

For these Claude Managed Agents (beta) endpoints, the terms come in two parts. First, they are not eligible for zero data retention (ZDR), with self-hosted Managed Agents under Legacy ZDR as the exception. Second, they are not eligible for HIPAA, a status that spans every Managed Agents sub-feature. Next to `/v1/sessions` in your map, it's useful to record that sessions are stateful resources whose transcripts remain until you delete them.